`ls "$OUTPUT_DIR"` at the end of a Bash command is how a file capture gets confirmed with the Claude API's code execution tool. `$OUTPUT_DIR` is the per-command directory whose top-level files are returned to your application, and the tool's description already instructs Claude to share files by copying them there. Claude itself never receives the result's `content` list of captured files. When your application relies on getting a file, prompt Claude to copy it and list the directory within a single command:

```bash
python /tmp/make_report.py && cp /tmp/report.pdf "$OUTPUT_DIR/" && ls "$OUTPUT_DIR"
```